**Troubleshooting: Git fails against GitHub in a Cowork task**

*Background.* Shell commands in a Cowork task on your computer run in a virtual machine (VM). If the task can reach `github.com`, the host is download-only: `git clone`, `git fetch` and `git pull` work over HTTPS, but `git push`, other uploads, Git LFS and SSH remotes (`git@github.com:`) are blocked. The restriction doesn't apply when **Which sites to allow** is **Any website** (individual plans) or **Domain allowlist** is **All domains** (Team and Enterprise).

*Symptom: `git push` fails with an explanation.*

```text
remote: Cowork blocked this request: only git clone, git fetch and plain downloads from GitHub work here, not git push, other uploads or Git LFS. To push or upload, use a terminal on your own computer.
```

Open a terminal on your own computer and run the push there.

*Symptom: `git` reports a closed connection.* This error gives no reason. It appears with an SSH remote, on fetch as well as on push. For cloning or fetching, switch to the repository's `https://github.com/` URL:

```bash
git clone https://github.com/example-org/example-repo.git
```

*Symptom: `Authorization error` from Git LFS.* This message doesn't state the cause either. Git LFS is among the blocked operations.

*Symptom: the push succeeded when you expected a block.* Check for the **Any website** or **All domains** setting first. Then ask whether your organization deploys Claude Desktop with its own model provider. In that deployment the admin's list of allowed hosts takes the place of the regular settings, and Claude Desktop doesn't block uploads to `github.com`, `registry.npmjs.org`, `registry.yarnpkg.com` or `crates.io`.

Even where the block applies, it isn't a security boundary, so don't depend on it alone to keep data inside the VM.